Tomás founded a three-room recording studio and pays for its software with a card issued in his own name. He is signing the business up for a Claude Team plan, and his bookkeeper wants invoices addressed to the studio instead of to Tomás.

Claude Team plans have a checkbox for this case, labeled "Use a different name on invoices". It is meant for a business that wants a name other than the one tied to its payment method. An organization Owner should check it while adding or updating the payment method in Organization settings > Billing, and then enter the company name in the "Bill to" field. Billing detail updates apply only to future billing cycles, so Tomás is better off having an Owner do this early. Invoices that are already completed cannot be changed retroactively.